Half of a travel agency's deployments that connect Claude to its itinerary server run on Kubernetes, and the rest run in containers on a Linux machine. The developer auditing them typed one command from her home directory with default settings and can't tell which deployment answered.

Auditing a Claude Enterprise MCP tunnel means printing the fingerprint of the certificate authority (CA) for each install, and each install must be addressed individually. How you point at one depends on the deployment method:

- **Helm:** use that install's own name and its own cluster context.
- **Docker Compose:** use that install's own deployment directory.

She should list every install, including stopped ones and any sharing a cluster or host, note the name and context or the directory for each, and repeat the print step per entry. The results are then compared with **Certificates** on the tunnel's page.